**Memo to a new engineer on our Go backend: sending code to the review agent**

Our code-review service uses Claude Managed Agents on the Claude API. The feature is in beta under the header `managed-agents-2026-04-01`. For each review we upload files through the Files API and mount them, which means attaching them to a session so that they appear in the agent's sandbox. Four points will save you time in your first week.

First, watch the field names. Many examples you will meet are in Python, where the mount location is `mount_path` inside a `resources` array. In Go those names are `MountPath` and `Resources`, and C# capitalizes them the same way. The billing team's Java service and the PHP storefront write `mountPath`. All of these spellings refer to one parameter.

Second, start each `MountPath` with a slash, because the path should be absolute. A value of `/cmd/server/main.go` resolves to `/mnt/session/uploads/cmd/server/main.go`. You do not need to create `cmd` or `server` beforehand, since parent directories are made automatically.

Third, send every language in the change. The agent can work with source code such as `.go`, `.py`, `.js`, `.ts` and `.rs` files, among others, and with documents such as `.md` and `.txt`. A pull request that touches a Go handler, a TypeScript client and a README can be mounted in full.

Fourth, leave vendor drops packed. When a partner sends a `.tar.gz` or `.zip`, upload it as it arrived and mount it at a path such as `/vendor/sdk.tar.gz`. The agent can extract archives with bash, so our service needs no unpacking code. One archive is also one mounted file, which helps because a session supports at most 500 files.